A production planner waiting on a finishing supplier notices that the bid deadline passed and two of three shops have answered. She assumes the quote round is finished.

It remains open. The supplier-quote-request skill of the Claude for Manufacturing plugin has a rule titled "Never close on silence": a sourcing event stays open until the buyer closes it or records a decision. A quiet supplier does not end it, a due date passing does not end it, and most of the bids arriving does not end it either. The skill never decides that a supplier who went quiet has dropped out, because decisions belong to the buyer.

Each run reports how many suppliers responded out of how many were sent the request, as a computed count, and names who has not responded. To get the round closed, the planner needs the buyer's decision.